**Is there a ready-made command in Anthropic's financial-services repo for planning what to do with a company after we buy it?**

Yes. The private-equity vertical plugin in Anthropic's anthropics/financial-services GitHub repository includes a slash command defined in `commands/value-creation.md`. Vertical plugins are the repository's bundles of skills, slash commands and data connectors, grouped by financial-services vertical. The command's header states its purpose and its argument:

```yaml
---
description: Build a post-acquisition value creation plan
argument-hint: "[company name]"
---
```

The company name is optional, so the command can be run with or without one. Like everything in the repository, it drafts analyst work product for review by a qualified professional, and the repository states that nothing in it constitutes investment, legal, tax, or accounting advice.